No logout is needed after installing Anthropic Sandbox Runtime (srt) on Windows, and the user's own network traffic, the machine's services and all other principals carry on unaffected. The reason lies in what the network rules match. They are Windows Filtering Platform (WFP) filters tied to the security identifier (SID) of a single account created only for sandboxed commands, the local user `srt-sandbox`.